`CLAUDE_CODE_WEBFETCH_CACHE_TTL_MS` is an environment variable that Claude Code 2.1.233 (August 14, 2026) added. It configures the TTL (time to live) of the session URL cache kept by the WebFetch tool. The release did not alter the default, which stayed at 15 minutes for anyone who leaves the variable unset.